**Turning off "Block other accounts after a member signs in"**

The **Block other accounts after a member signs in** switch keeps personal accounts and other organizations' accounts out of Claude Desktop. Turning it off removes that block from every device. An administrator finds it in the Enterprise Admin Console under **Desktop sign-in** in **Organization settings > Desktop 3P > Connection**. Remove users from the organization only after their devices get the change, because a removed user's device can't get it. A device gets it when a user next uses Claude Desktop there while signed in to the organization.